**Q: How does the rebalance review in Claude for Financial Advisors treat cash when a household has private-fund commitments that haven't been called yet?**

If a connected system has a tool for the household's upcoming private-fund capital activity, the `portfolio-rebalance-review` skill tells Claude to call it before treating cash balances as available. Committed-but-uncalled capital-call obligations are netted out of deployable cash, and any near-term call appears as a flag beside the cash figures it affects. Sometimes nothing answers for capital calls: no such tool exists, the tool errors or refuses, or the data is an uploaded export. Claude then notes the gap once if the household holds private funds. Whether or not it holds them, Claude doesn't read any account's cash as a likely call reserve.